The spinner on a solar installer's quoting tool never stops. A sales rep had briefly halted a job estimating panel layouts for two hundred roofs, the estimates later finished, yet the wrap-up note that dismisses the spinner never came.

The tool treats the agent's final words as its completion signal, and that signal is unreliable after a `user.interrupt` in Claude Managed Agents (beta). When a dynamic workflow run ends, the agent normally takes a turn on the ending notice. Following an interrupt, that turn might not come.

The run's ending is still reported: `workflow_run.status_ended` is sent for a run that ends after the interrupt. The quoting tool should dismiss the spinner on that event and read `result` directly. If the rep still wants a written wrap-up, the tool sends a `user.message`, which gives the agent a turn to write it.